**The `source_type` field of `RBACGroup`**

`source_type` tells how an RBAC Group was created and takes one of two values in the Claude API's `RBACGroup` object. `"direct"` applies to groups created directly, for example in the organization's admin settings or via the API. `"scim"` applies to groups provisioned by the identity provider. The field belongs to the RBAC Groups API, which is available to Claude Enterprise organizations only.